Trussi AI, the Claude marketplace plugin for the Trussi roofing CRM (customer relationship management system), lists ten tools whose names start with `trussi_get_`. Tools are the named operations that the plugin makes available to Claude. In the order of the listing, the get tools are:

```
trussi_get_activity
trussi_get_collections
trussi_get_dashboard
trussi_get_leaderboard
trussi_get_marketing_channels
trussi_get_pipeline
trussi_get_profit_analysis
trussi_get_project
trussi_get_project_worksheets
trussi_get_revenue_trend
```